The brand-review skill, run as `/brand-review` in Anthropic's Marketing plugin (anthropics/knowledge-work-plugins repository), defines or evaluates a brand voice by placing its attributes on seven spectrums. Formality runs from formal and institutional to casual and conversational. Authority runs from expert and authoritative to peer-level and collaborative. Emotion runs from warm and empathetic to direct and matter-of-fact. Complexity runs from technical and precise to simple and accessible. Energy runs from bold and energetic to calm and measured. Humor runs from playful and witty to serious and earnest. Innovation runs from cutting-edge and forward-looking to established and proven.